# How to audit what is filling your Claude Code context window

Published token counts for a Claude Code session are only representative, because real usage varies with CLAUDE.md size, MCP servers, and file lengths. These steps measure your own session.

1. **Get the live breakdown.** At any point in a session, run:

   ```
   /context
   ```

   Claude Code reports actual context usage grouped by category and adds optimization suggestions. The report includes which CLAUDE.md files and which auto memory files loaded. Both kinds of file enter context before you type your first prompt.

2. **Go down to individual files.** When you are in fullscreen mode, run the longer form to see the per-file list:

   ```
   /context all
   ```

3. **Edit the instruction and memory files.** If the breakdown shows a CLAUDE.md or auto memory file that you want to change, run:

   ```
   /memory
   ```

   This command opens those files for editing. The division of labor is simple: `/context` tells you what loaded, and `/memory` lets you change it.

4. **Move large reads elsewhere.** Every file that Claude reads in the main conversation adds to your context. If file reads account for much of the usage, delegate upcoming research to a subagent, a helper with its own separate context window. The contents it reads remain in that window instead of yours, and your session receives only a summary plus a small metadata trailer.